In Claude Managed Agents (beta), the stop reason `requires_action` appears when the agent calls a custom tool (a tool run by your code) that was declared on the agent but that no worker or client serves. The session pauses at that point, and the pause lasts until something posts the result as a `user.custom_tool_result` event. A self-hosted sandbox worker responds only to tools registered with it, so a declaration on the agent does not by itself get a call answered.